**Q: We have a TypeScript agent on the Claude Agent SDK with `permissionPrompts: 'none'` set. What happens to a tool call that still needs approval at the end?**

With this option, Claude Code doesn't call your `canUseTool` approval callback at the final step of permission evaluation:

```typescript
permissionPrompts: 'none'
```

A `PermissionRequest` hook still gets a chance to decide the call. If the hook doesn't decide, Claude Code denies it. To keep a say over unresolved calls under this setting, put that logic in a `PermissionRequest` hook. The option belongs to the TypeScript Claude Agent SDK and requires Claude Code v2.1.259 or later.